A product setting labeled "thinking off" cannot be honored for every Claude model in the Messages API. Some models run adaptive thinking permanently, meaning that Claude itself determines when and how much to think and the caller has no off switch. Among the Opus and Sonnet models, three belong to this always-on group: Claude Sonnet 5.6 (`claude-sonnet-5-6`), Claude Opus 5.5 (`claude-opus-5-5`), and Claude Opus 5.6 (`claude-opus-5-6`). An application that offers these models should not present thinking as optional for them.